**Q: I trimmed redundant instructions from our Claude prompt. Fewer tokens, same meaning. Can I report that as a latency win?**

Not yet. A shorter or cleaner prompt is a proposal until two things are shown on your workload: your project's eval (its quality test) shows that quality held, and a measurement shows that the wait fell. That is the first ground rule of `/claude-api latency-optimize`, and prompt cleanup gets no exemption. An edit that adds no cost in dollars can still change the answers.

Time the old prompt beside the new one in the same run, on the same tasks, from the same client, because latency varies with traffic load and time of day. If the difference is inside the noise, the result is "can't tell". Without an eval, label your timings "quality not checked".